**Handling table-heavy financial statements with Claude Haiku 5.5**

Financial statement PDFs are packed with tables, and tables are hard to parse with traditional PDF parsers. An easier route is to render the pages as pictures and let the model read them. With Apple's fiscal 2023 statements, that means producing PNG images, encoding them in base64, and handing them to Claude Haiku 5.5 (`claude-haiku-5-5`) for extraction. The Claude Cookbook takes this approach in its recipe "Using Haiku as a sub-agent," where Haiku sub-agents work from the page images.